**Four model profiles for Claude fast mode**

A developer who has already picked a model needs to know where that model can run faster. Fast mode, a faster inference configuration that raises output tokens per second by up to 2.5x at premium pricing, exists only on select models. Support is recorded per combination of model, platform and API, and each combination has its own status (available or research preview) and its own beta header rule. Knowing that a model "has fast mode" is therefore not enough. The profiles below cover the four models whose status is available.

*Claude Fable 5.2 and Claude Mythos 5.2* share one profile. Both run fast through the Messages API on the Claude API, on Claude Models on Google Cloud (Anthropic managed), on Claude Models on Google Cloud (Google managed), and on Microsoft Foundry (hosted on Anthropic). No platform lists either model for fast mode in Managed Agents, and Microsoft Foundry (hosted on Azure) does not list them at all.

*Claude Opus 5.5* has fast mode through both the Messages API and Managed Agents on the Claude API and on the Anthropic managed Google Cloud platform. Microsoft Foundry (hosted on Azure) adds it through the Messages API. The gaps are the Google managed platform and Microsoft Foundry (hosted on Anthropic).

*Claude Opus 5.6* is confined to Google Cloud. The Messages API offers it on both the Anthropic managed and Google managed platforms, while Managed Agents offers it only on the Anthropic managed one. Neither the Claude API nor Microsoft Foundry lists it.

Laid over each other, the profiles meet in a single place. The Messages API on Claude Models on Google Cloud (Anthropic managed) is the only spot with all four models. The Google managed platform has three of them and lacks Claude Opus 5.5.